**Every call my app makes to Claude starts with the same system prompt and the same handbook. Any way to make that cheaper?**

Cache the repeated parts. When every request to Claude includes the same system prompt or the same documents, caching that content saves both time and money. The feature is called prompt caching, and your system prompt and handbook fit the case because every request repeats them.

You can learn how to do this in the Claude Academy course on giving Claude the right context. Its lessons use the Messages API, where you write each request yourself, and its code is in Python. Claude Managed Agents, the other way to build with Claude and now in beta, has prompt caching built in.